Something goes wrong between Ravi's Claude Code plugin and the warehouse system it connects to, but the normal session gives him little to go on. He can't tell whether the failure is in connecting, signing in or calling a tool.

Claude Code can write debug logs if he starts it with a flag:

```bash
claude --debug
```

The `mcp-integration` skill in the plugin-dev plugin (anthropics/claude-plugins-official) says what to look for in that output when debugging an MCP (Model Context Protocol) server. The four things are MCP server connection attempts, tool discovery logs, authentication flows and tool call errors. Ravi's three suspicions each match one of these entries, and the discovery logs cover a fourth stage, the point where the server's tools are found.